# How to launch a dynamic workflow from the Python Agent SDK

A dynamic workflow is a JavaScript orchestration script that Claude writes and the Claude Code runtime executes in the background. The Claude Agent SDK drives that runtime, so a Python program can start one.

**1. Allow the tool.** Include `Workflow` in `allowed_tools`. Here `WORKSPACE` is your working folder and `MODEL` is the session's model:

```python
options = ClaudeAgentOptions(
    cwd=str(WORKSPACE),
    model=MODEL,
    allowed_tools=["Read", "Write", "Edit", "Glob", "Grep", "Workflow"],
    permission_mode="acceptEdits",
    max_turns=40,
    setting_sources=[],
)
```

**2. Ask for a workflow.** Say so in the prompt, for example: "Use a workflow to fact-check the draft investor update at investor_update.md against the source documents in sources/."

**3. Stream the run.** The launch, the progress events, and the completion all arrive through `query()`. A background workflow yields one result per turn, first for the launch turn and then for the final turn after completion, so keep the latest one.

**4. Read the output.** Your session receives whatever the script passes to `return {...}`. Working data such as individual verdicts and quoted lines remains in script variables and does not fill Claude's context.

**5. Keep the script if it worked.** The `Workflow` tool result includes a path to the persisted script. Read the file, edit it, place it in the project's `.claude/workflows/` directory, and commit it. Any person or agent working in that project can then re-run the orchestration by name.

For an interactive view, use the Claude Code CLI: `/workflows` lets you watch runs there, and a keystroke saves a workflow.